**A message with a role I've never handled would crash my Inference hooks parser. How tolerant does it have to be?**

Tolerant enough to skip it. The Inference hooks protocol for Claude Enterprise grows over time, and a later revision may add roles besides `user` and `assistant`. Your AI security server should ignore those messages, along with unknown fields anywhere in a frame, unknown `metadata` keys, new `source.application` values and content blocks whose `type` it doesn't recognize. None of these is grounds for rejecting a request: read what you know and pass over the rest.

One trap deserves attention. The arguments of a tool call, found in `input`, are not protocol fields. Scan them even though their names are unfamiliar to your code.